**Decision guide: which new values can go to devices on older Claude Desktop versions?**

An organization whose devices run several Claude Desktop versions has to decide whether a managed configuration value can ship now or must wait for the upgrade. Start with the configuration changelog, which files each key under the release that first shipped it and gives both the MDM key name (plist or registry) and the JSON shape (local file or bootstrap remote configuration). The two spellings don't always match.

**Ignored by older versions.** Release v20.12914.0 (2026-12-31) let an `sshConfigs` entry set `startDirectory`, the folder on the SSH host where new Code sessions start. The value has to begin with `/` or `~/`. Older versions ignore the field, so only upgraded devices open sessions in that folder.

**Better held until the upgrade, above all where WSL (Windows Subsystem for Linux) is used.** Two limits rose in v20.24353.0 (2027-01-05):

- `inferenceModelPricingMultiplier` went from a maximum of 1 to a maximum of 10. An older version ignores anything above 1 and can block WSL sessions.
- `usageTags`, which is in beta, went from 16 tags to 64. An older version that receives more than 16 offers no tags at all and can also block WSL sessions.

With a mixed fleet, keeping the multiplier at 1 or below and the tag list at 16 or fewer avoids both problems.

**Tied to a release.** The `inferenceModelPricing` fields `cacheWrite1hPerMtok` (rate for 1-hour cache writes) and `longPrompt` (rates for long prompts) also arrived in v20.24353.0, so plan them for devices on that release or later.